Disabling Anthropic's Compliance API takes no separate procedure from enabling it. Suppose an admin turned the API on in spring and now wants it off: the admin returns to the setting used during setup, the **Compliance API** toggle. Before flipping it, the admin should know that whatever activity and transcripts aren't captured while the API is off stay lost. Claude Console organizations that have Enterprise Frontier Safeguards don't have this self-service option.